# Checklist: switching off three prompt input features in Claude Code

Three features around Claude Code's prompt input each have a different off switch.

**"You should know" notes.** This built-in mod is a plugin that ships inside Claude Code, requires v2.1.287 or later, and is off by default. While on, it shows a short note above the prompt input about something you might have missed. If you enabled it, either route turns it off:

- Run the command below at the Claude Code prompt, or turn the plugin off from the **Built-in** tab in `/plugin`.
- Choose **Dismiss** on a note without opening **Learn more** first, then choose **Turn off suggestions** on the `Dismissed.` line. That line clears after 20 seconds.

```text
/plugin disable cc-plugin-you-should-know@builtin
```

**Emoji shortcodes.** This feature turns text such as `:heart:` into ❤️. Set `emojiCompletionEnabled` to `false` in `settings.json`. The one setting disables both the suggestion popup and the inline replacement.

```json
{
  "emojiCompletionEnabled": false
}
```

**Spell checking.** Misspelled words are underlined only when a `spellcheck` setting enables the feature. If you turned it on for all your projects by adding `{ "spellcheck": { "enabled": true } }` to `~/.claude/settings.json`, return to that same file and either delete `spellcheck` or change the value:

```json
{
  "spellcheck": { "enabled": false }
}
```

This edit doesn't help when your organization enabled spell checking through one of its managed settings sources. The managed setting applies to every user who receives it, and those users can't turn it off.